**If I set `read_console` to enabled in `configs`, does the SDK supply the behavior? My driver class has no such member.**

It doesn't. For the beta browser toolset in the Anthropic Python and TypeScript SDKs, `configs` turns members (individual tools such as `read_console`) on and off, and your driver does the work. Enabling a member that the class lacks counts as a configuration error. The direct fix is to implement `read_console` in the driver, or to drop that entry from `configs`.

One exception exists. When the class overrides `execute`, the method you override to add hooks around calls, the SDK treats every member as implemented. Enabling the missing member is then no longer a configuration error.